**UGC Video Ads Skills - Automations.app: scope and pre-production skills**

User-generated content, abbreviated UGC, is the subject of UGC Video Ads Skills - Automations.app, a plugin listed in the Claude marketplace on claude.com. The listing describes it as 17 practical skills for authentic UGC video ads. The plugin is instruction-only: it has no built-in publishing, recording or media generation.

According to the listing, the 17 skills span creator briefs, first-three-second hooks, scripts, product demonstrations, testimonials, vertical 9:16 production, captions, editing, creative variants, testing, measurement, localization and compliance. Two items in that range, briefs and scripts, match two of the skills that the listing names.

The first is `ugc-creator-brief`. It prepares a clear production brief for a UGC creator. The brief includes deliverables, proof, talking points, filming instructions, review and usage rights. The skill has a stated limit: it does this work without contacting or booking creators.

The second is `ugc-creator-script`, which plans or drafts conversational scripts for UGC video ads. It works from a supplied product brief and uses an authentic creator voice, timed beats, evidence and a clear CTA (call to action).

The word "brief" appears in both descriptions with a different role in each. In `ugc-creator-brief`, a creator production brief is what the skill prepares. In `ugc-creator-script`, a product brief is something supplied to the skill for use in planning or drafting. In both cases the result is written material, a brief or a script, which fits a plugin that does not record or generate media.